**If I call activate on Claude API External Storage that's already available, I expect it just comes back as it is, with no fresh check of the bucket. Is that how it works?**

Yes. Activate External Storage, one of the Claude API's beta Organization endpoints, acts on pending External Storage, meaning a bucket in the organization's own cloud account that was registered and saved as `pending_configuration`. It verifies that storage and makes it available:

```
POST /v1/organizations/external_storage/{external_storage_id}/activate
```

Storage that is already available, active or draining is returned unchanged, and no check is run on it. Calling the endpoint on storage in one of those three statuses therefore does not verify the bucket again.